**Empty error files in a nightly job**

A site reliability engineer runs a nightly job that calls Anthropic's `ant` command-line tool and saves its normal output to a file. When a request fails, the job parses that file for the error's JSON and posts the message to the team. After an upgrade, failed runs leave no error in the file.

The behavior changed in version 2.17.0 of the `ant` CLI, released on 2026-12-07, which began printing API errors on stderr (the standard error stream) instead of stdout (the standard output stream). Scripts that read an error's JSON from stdout need to read it from stderr.

The repair is to capture the second stream separately and parse that file on failure. Here `"$@"` stands for the job's existing arguments:

```sh
ant "$@" > result.out 2> error.out
```